**Retrieving one Plugin with the Claude API's Plugins API**

The Plugins API is a group of organization-level endpoints in the Claude API. One of them, Get Plugin, answers a narrow question: given the ID of a Plugin, what is its record? The request is `GET /v1/organizations/plugins/{plugin_id}`, and the reply is a single Plugin object. The `plugin_id` path parameter is a string that begins with `plugin_`, such as `plugin_01JyHfbRkZvD1gW7oTqXc3Ne`.

Three conditions govern a call.

*The organization.* Only Claude Enterprise organizations have the Plugins API. Claude Platform (Claude Console) organizations cannot use it, and organizations with HIPAA readiness enabled cannot use it either.

*The credential.* Get Plugin recognizes two kinds of key. An Admin API key qualifies when it carries the `read:plugins` scope or the `read:org_audit` scope. A Compliance Access Key qualifies when it carries `read:compliance_org_data`, and that scope is accepted only while the Compliance API is enabled.

*The request rate.* The limit is 300 requests per minute. It is counted for the organization the key was created in, or for the parent organization when the key has no organization of its own. Get Plugin does not have this allowance to itself: every Plugins API `GET` request and every validation request draws on the same 300. An organization whose other Plugins API `GET` and validation requests already amount to 200 in a minute has 100 left for Get Plugin in that minute.